A platform administrator is writing a Go tool to tidy up his organization's Anthropic keys. The plan is to list every key, separate the kinds, update some and remove old administrative ones automatically.

Most of the plan fits the Admin API key support in the Anthropic Go SDK. Version 2.22.0, released on 2026-12-14, added reading, updating and deleting Admin API keys. It also added listing Admin API keys, filtering the API key list by type and principal, and the `key_type` field.

The removal step is the exception. Version 2.26.0, released on 2026-12-21, removed the endpoint that deletes Admin API keys. His tool can list, filter, read and update those keys, but the deletion step, which 2.22.0 had supported, has to come out of the design.